Scouts at a basketball club use an agent on Claude Opus 5.6 that compiles player reports. The developer plans to give it a token allowance per report and has three guesses from three colleagues.

Measurement replaces the guesses. The allowance is a task budget (beta, Messages API, header `task-budgets-2026-03-13`), an advisory token total for one agentic loop, and it is sized in four steps:

1. Run a representative sample of reports without `task_budget` set.
2. Record the total tokens spent on each report: `usage.output_tokens` summed over all requests, plus the tool results appended between them.
3. Set `task_budget.total` to the 99th percentile of those totals, and to no less than the 20,000-token minimum.
4. Check how the behavior of Claude Opus 5.6 changes, then move the budget up or down.

The budget then follows the club's real distribution of report lengths.